Platform support for context editing, the beta feature that clears selected tool results and thinking blocks from Claude conversation history, spans seven offerings. Three involve Amazon: Claude Platform on AWS, Amazon Bedrock, and Amazon Bedrock (bedrock-runtime). Two involve Google: Claude Models on Google Cloud (Anthropic managed) and Claude Models on Google Cloud (Google managed). The remaining two are the Claude API and Microsoft Foundry. On all seven, the feature is offered through the Messages API, has beta status, and covers all models.